Turning off up-front thinking on Claude Sonnet 5.5 takes the `between_tools` thinking setting:

```json
{"thinking": {"type": "between_tools"}}
```

Two effort levels don't accept it, and requests at those levels keep up-front thinking on. The same two levels make both thinking and replies much longer, which is why a developer should have measured better quality before choosing them. They are `xhigh` and `max`.